**Tidying events without emailing everyone**

Nadia organizes rehearsals for a community choir. She asked Claude to fix the title on one rehearsal event in her Google Calendar, and several singers wrote back asking what had changed. She has six more events to correct and would rather not fill everyone's inbox over small edits.

The emails came from Google Calendar. When Claude adds, changes, or deletes an event through the Google Calendar connector, Google Calendar can email that event's guests. The way to avoid this is to tell Claude not to notify them. Nadia can put it in the request itself: "Rename the Thursday rehearsals to Spring Concert Rehearsal, and don't notify the guests." The same instruction is worth including when she asks Claude to create an event with guests or to delete one.